**We push Claude Desktop config by MDM and don't touch the admin console. What's the JSON for the Salesforce plugin marketplace?**

Add the following entry to the `allowedPluginMarketplaces` key of your managed configuration. If you use a bootstrap server, the same entry goes under that key in the bootstrap response.

```json
{
  "source": "github",
  "repo": "salesforce/salesforce-skills",
  "ref": "claude-prod-ga"
}
```

It points Claude Desktop at the `salesforce/salesforce-skills` repository on GitHub, at the ref `claude-prod-ga`. With this entry the marketplace stays available, and each user installs the Salesforce plugin once. The Salesforce MCP server is a separate entry under `managedMcpServers`, and without it users get the plugin's skills but not its Salesforce tools.